**Q: How do I change a teammate's permission mode while it's already working in a Claude Code agent team?**

Press `Shift+Tab`, which cycles through the permission modes. Where you press it depends on the display mode. For a split-pane teammate, which has its own pane, press it in that pane. For an in-process teammate, select it in the agent panel, press Enter to view its session, and press `Shift+Tab` there. The in-process teammate checks its mode when it starts its next turn. It can also end up running in the mode of the lead, the main session coordinating the team, instead of the one you picked. Agent teams are experimental and require `CLAUDE_CODE_EXPERIMENTAL_AGENT_TEAMS=1`.